**How to Get Outfit Recommendations from J.Crew's Style Advisor**

Style Advisor is an AI stylist on JCrew.com that uses Claude. These steps describe it as it stood at its launch on November 12, 2026.

**Check that it covers what you are shopping for.** At launch, Style Advisor was offered in the U.S. and handled both women's and men's styles.

**Choose a starting point.** You can come to it in either of two ways:

- Begin with a single piece. Pick one item, and Style Advisor suggests the other pieces that complete the look.
- Begin with an occasion. Say where you are going, whether that is a vacation, a holiday party or a wedding, and it recommends outfits for that event.

**Look at the photos.** Style Advisor presents its recommendations in photographs, so you see the full outfit. Each recommendation starts from a look that J.Crew's stylists created for the brand's catalog shoots.

**Refine the result.** After the first set of looks appears, you can keep adjusting what you asked for.

**Know whose taste you are getting.** The suggestions reflect J.Crew's styling. Anthropic's article on the launch says that because every look comes from J.Crew's stylists, the recommendations stay consistent with J.Crew's styling point of view.